Before you rely on uploaded files with self-hosted Claude Managed Agents, check where they need to end up. A client can't download an upload again, and a worker that you started yourself doesn't receive it. A sandbox on Kubernetes receives it only when copying is turned on too. All of this assumes that uploading works in the first place, which requires setting up the Files API on the server, since it is off after installation.